Choosing a geography one request at a time is possible on Claude Platform on AWS for Claude 4.6 and later models. Earlier models answer such a request with a 400 error. With the Python SDK's `AnthropicAWS` client, the choice is an extra argument to `messages.create`, shown here for Claude Opus 5.6:

```python
from anthropic import AnthropicAWS

message = AnthropicAWS().messages.create(
    model="claude-opus-5-6",
    max_tokens=1024,
    inference_geo="us",
    messages=[{"role": "user", "content": "Name three rivers."}],
)
print(message)
```

The argument that selects US inference is `inference_geo`.